A freight brewery's ordering bot stays busy all evening, and its maintainer keeps postponing a change of the connection secret because he expects active tool calls to drop the moment the old value dies.

The bot reaches the brewery's private MCP server through an MCP tunnel, which is in research preview on Claude Platform. Its secret is the tunnel token, and the tunnel's detail page in the Claude Console has a **Rotate token** button. Clicking it invalidates the current token and issues a new one. Rotating requires the admin role in the organization.

His worry is unfounded for live traffic: rotation does not sever cloudflared connections that are already established. He can rotate, redeploy the tunnel stack in his network with the new token, and let the old connections drain. The rotation is recorded in the organization's Compliance API activity log.